The move from `call_logs` to `call_history` in Zoom Phone should be handled as a schema migration, not a drop-in endpoint swap, says the phone reference of the partner-built Zoom plugin for Claude. Common complaints are fields missing after the migration and call analytics pipelines that break. The reference advises building a mapping layer from legacy fields to current call history and call element fields, persisting both legacy and new IDs during the transition for reconciliation, and updating downstream reports that assumed removed fields.